Preparing a training session for her team, the general counsel of a game studio wants a short list of contract terms serious enough that nobody should approve them quietly.

She can start from the examples that the `/review-contract` skill, in the Legal plugin of Anthropic's knowledge-work-plugins repository, gives for its RED (Escalate) label. RED covers clauses outside the acceptable range, triggering an escalation criterion, or posing material risk. The six examples are:

- Uncapped liability, or no limitation of liability clause.
- Unilateral broad indemnification with no cap.
- Assignment of pre-existing IP (intellectual property).
- No DPA (Data Processing Agreement/Addendum) offered when personal data is processed.
- Unreasonable non-compete or exclusivity provisions.
- Governing law in a problematic jurisdiction with mandatory arbitration.

Such clauses require senior counsel review, outside counsel involvement, or business decision-maker sign-off. The plugin does not provide legal advice.